A help-desk technician at a logistics firm keeps getting the same ticket: the new company sign-in settings for Claude Desktop have not taken effect on some laptops. The settings come from a bootstrap server, a server that returns configuration values to the app.

In Claude Desktop on 3P, the key involved is `inferenceIdpOidc` (since version 2.7032.0), which describes the organization's OpenID Connect identity provider, and it is marked consent required. A value that a bootstrap server delivers applies only after the user approves it. The exception is a device where machine-scoped device management set that server's address. The `trustBootstrapDelivery` key overrides this default.

The technician can ask the affected users to approve the value, or ask the administrators to deliver it another way. Set in an MDM profile, the local configuration file or the Enterprise Admin Console, `inferenceIdpOidc` needs no approval.